Accuracy stayed between 78% and 85%, within run-to-run noise, while the bill changed sharply in Anthropic's bug-report triage test on an earlier Claude model. With the same model and tools and three runs each, a six-section memo came to $1.40 USD per run, the original two-line reply to $0.57 USD, and a one-line reply to $0.49 USD. Asking for what will be read, rather than what looks thorough, is done through the agent's final-answer instruction.